One sentence with five slots captures how a company positions itself in the `/competitive-brief` skill: "For [target audience], [product/company] is the [category] that [key benefit/differentiator] because [reason to believe]." The skill's example casts Acme as "the campaign management platform" for mid-market SaaS marketing teams. Such a sentence is defined or reverse-engineered for the user's own company and every competitor. Anthropic's marketing plugin, in the knowledge-work-plugins repository, calls this the Positioning Statement Framework.